**What to ask for in a postmortem request**

A complete postmortem has a timestamped sequence of events, a customer impact summary, a root cause with its contributing factors, and action items that each have an owner, all in the team's template. It also describes system behavior rather than anyone's mistake. One message to Claude Cowork can request all of that. The sample postmortem prompt does so, opening with the channel name `#inc-2026-04-22-checkout-5xx` and including the instruction "Be blameless."